**Q: I handle budgets for our Claude Enterprise organization. My understanding is that Project tags has reached general availability and works with the codes we already have. Is that right?**

Yes, with one condition: the Claude changelog says Project tags is generally available for *eligible* Claude Enterprise organizations, so your organization has to be eligible.

The feature lets people attach tags to three kinds of things: projects, chats, and sessions. The tags are codes that your organization already uses. Once items are tagged, you can see most of their spend by tag. For budgeting, note that the changelog says "most of their spend", so the view by tag should not be read as a promise to cover all of it.